**Flags, stdin documents and `@file` references**

The `ant` CLI for the Claude API offers three mechanisms for passing a request body: flags, a stdin document, and `@file` references. Flags carry scalar fields and short structured values. A stdin document, supplied on standard input, carries nested or multiline bodies. An `@file` reference is a path prefixed with `@` that pulls a file's contents into a string or binary field. The shape of the data determines which mechanism is the right one.